**Swapping documents while keeping Claude's cached tools and instructions**

Knowledge base documents may change daily while an application's tools and system instructions rarely do. In Claude prompt caching, a change invalidates only its own segment and what comes later, so ordering matters. Keep the static instructions in the first system text block and the retrieved documents in a second one, and end each with a breakpoint, as the tool list also does. A Messages API request built this way still reuses its cached tools and instructions after a document update. Each breakpoint is the field `"cache_control": {"type": "ephemeral"}`.